**Q: I run a .NET service with OpenTelemetry already wired up. I moved to Anthropic.GoogleCloud 0.2.0 for the tracing, but I see nothing from the Anthropic client. What do I have to register?**

Register the SDK's source with your tracer provider, the OpenTelemetry component that collects spans from the sources added to it. When version 0.2.0 of the Anthropic C# SDK's Anthropic.GoogleCloud package introduced native OpenTelemetry tracing on 2026-10-14, the way to get the SDK's spans was to add this source name, trailing asterisk included:

```
com.anthropic.sdk.csharp*
```

If the source is already there and spans are still missing, check that tracing hasn't been turned off. A client initialized with `OpenTelemetry = false`, or a setting of `ANTHROPIC_OPEN_TELEMETRY=false`, disables it.